**Q: How do I generate the key that my self-hosted Claude Managed Agents server uses to sign agent tokens? And is it safe to put this in a setup script we rerun?**

Run these two commands at the top of the extracted server archive:

```bash
mkdir -m 700 agent-identity
openssl genpkey -algorithm RSA -pkeyopt rsa_keygen_bits:2048 -out agent-identity/signing-key.pem
```

They create a 2048-bit RSA key at `agent-identity/signing-key.pem`, which the agent identity feature uses to sign the short-lived JSON Web Tokens that name each agent.

Keep this step out of a script that reruns. Creating the key again and repeating the public key export (`cma-server export-issuer`) can overwrite your key and publish a different one. Receivers, the MCP servers or gateways that check tokens against your published keys, then refuse the tokens your servers send.